**How can I force a fresh worker signing key on a restored database?**

*Self-hosted Claude Managed Agents. I thought the key that signs worker tokens lived outside Postgres, but a colleague says our backup has the old one.*

Your colleague is right: that key is stored in the database, so a restore returns the one from backup time. If you've replaced the key since then, delete the restored one, and the server generates a new key at startup. On Kubernetes, connect to `<database>` as `<role>`:

```sql
DELETE FROM store_config WHERE key = 'worker_token_key';
```

On Docker Compose, pipe the statement in from the old Compose directory:

```bash
echo "DELETE FROM store_config WHERE key = 'worker_token_key';" \
  | docker compose exec -T postgres sh -c 'psql -U "$POSTGRES_USER" -d "$POSTGRES_DB"'
```